`AnthropicClientExtensions` and `AnthropicBetaClientExtensions` are one example of hand-written logic that exists twice in the Anthropic C# SDK, once for stable and once for beta; `MessageContentAggregator` and `BetaMessageContentAggregator` are another. The platform packages duplicate plumbing too: Bedrock and Vertex each have request validation and URL rewriting, and SigV4 signing appears in both `Anthropic.Aws` and `Anthropic.Bedrock`. CLAUDE.md in anthropics/anthropic-sdk-csharp warns that a fix usually needs applying to every copy.